**Worked example: comparing standard and premium seats on Claude Team**

Anthropic's Claude Team plan offers standard seats and premium seats. This example uses the prices that Anthropic announced on January 28, 2026, to work out what ten seats of either kind would cost each month.

**Step 1: list the rates.** Under monthly billing, a standard seat was $25 per month and a premium seat was $125 per month. With the annual discount, which was new for premium seats, the rates were $20 per month for standard and $100 per month for premium.

**Step 2: multiply by ten.**

| Seat type | With annual discount | Billed monthly |
|---|---|---|
| Ten standard seats | $200 per month | $250 per month |
| Ten premium seats | $1,000 per month | $1,250 per month |

**Step 3: measure the discount.** Choosing the annual discount saves $50 per month on ten standard seats and $250 per month on ten premium seats. In both cases the discounted rate is 20 percent below the monthly rate.

**Step 4: compare price with usage.** A premium seat includes five times the usage of a standard seat. It also costs five times as much under either billing choice, since $100 is five times $20 and $125 is five times $25. Both seat types include more usage than the Claude Pro plan.

**Step 5: check Claude Code access.** Claude Code does not separate the two options, because it is included with every Team seat. A developer shipping features and a product manager automating workflows both have it, whichever seat they hold.